Webhooks in Claude Managed Agents (beta) notify an application when a session's state changes, which removes the need for polling. You register the receiving endpoint in the Console. Each delivery is verified with HMAC. The payload is thin, meaning that it carries little detail itself, so the receiver follows up by fetching the details. A handler thus has two jobs for each notification: verify it, then fetch.